**`cursor` and `nextCursor` in `skills/list`**

`cursor` and `nextCursor` paginate `skills/list`, the method that enumerates a server's skills (directories of agent instructions with a `SKILL.md`) in SEP-2640, the Model Context Protocol (MCP) Skills Extension proposal created on 2026-04-23 (Final, historical record). The scheme mirrors the base protocol's list methods. A request accepts an optional `cursor`. When a result includes `nextCursor`, the client passes that value back to retrieve the following page. Each entry is atomic, meaning that a skill's `resources` set, the description of its files, is never split across pages.